**How many toolsets does Field monitor have, and how much configuration does the non-Notion one need?**

It has two, and the non-Notion one is a single line. The Field monitor agent, a Claude Managed Agents quickstart that writes a weekly brief from software blogs, lists its tools in the frontmatter of `agent.md`:

```yaml
tools:
  - type: agent_toolset_20260401
  - type: mcp_toolset
    mcp_server_name: notion
```

The first item is the agent toolset. It is identified by `type: agent_toolset_20260401` and carries no further settings in this template. The digits are part of the type name, so copy them exactly. The second item is the toolset for the agent's Notion MCP (Model Context Protocol) server, and only that entry has an extra key: `mcp_server_name`, which names the server it belongs to.